`max_tokens` covers more than the words a user reads: on the Claude API, this cap on a single response also counts thinking tokens. Many Claude models think by default, so the value needs headroom for thinking even when the expected answer is one word. A cap sized only for that word can end the response before any text has been produced.